# How to Clear Out Old Claude Code Transcripts

Every Claude Code session, a saved conversation tied to a project directory, leaves a transcript file on your machine. You can let transcripts expire, change when they expire, or delete them early.

## Let them expire

Nothing has to be configured for this. Transcripts age out under the retention sweep rules, and the retention period is 30 days unless you change it.

## Change the retention period

Open `settings.json` and set `cleanupPeriodDays`. This setting replaces the 30-day default with the period you want.

## Add an age limit for Claude Desktop's Code tab

Transcripts from the Code tab in Claude Desktop have a setting of their own. Put `desktopSessionCleanupPeriodDays` in user settings or managed settings to limit how old those transcripts can get.

## Delete a project's data early

When a project is finished and you would rather not wait for the sweep, run:

```bash
claude purge
```

The command deletes a project's transcripts along with its related state.

## Know what `claude rm` leaves behind

`claude rm <id>` deletes a background session, and it is easy to mistake for a transcript cleanup command. The transcript survives the deletion. It remains on disk, and the conversation can still be reopened:

```bash
claude rm <id>
claude --resume
```

The second command opens the session picker. If the aim is to remove transcript files sooner than retention would, `claude purge` is the command that does so.